**Q: Does one WebSearch call in Claude Code equal exactly one search?**

Not necessarily. A single call to Claude Code's WebSearch tool may issue as many as eight searches against Anthropic's web search backend. Eight is the upper bound for one call, so a call can use fewer but never more.

The output type doesn't change with the number of backend searches. WebSearch hands Claude result titles and URLs, and it leaves the result pages unfetched. To read one of those pages, Claude calls the WebFetch tool afterward.